The IP allowlist and tenant restrictions of a Claude organization, both available on the Enterprise plan, do not cover the messages people send Claude in Slack through Claude Tag. Having either control configured puts no limit on those messages. To decide who can use Claude in Slack on an Enterprise plan, an Owner turns to **Restrict to roles with Claude Tag access**, which limits Claude to members whose role grants the **Claude Tag in Slack** capability.